**Q: I've done plenty of AI video work, and for a single short clip I'd drop to `seedance-2.0-i2v`. Doesn't QuickDesign's UGC pipeline do the same?**

It doesn't. The UGC video pipeline in the QuickDesign skill (anthropics/claude-plugins-community) holds that length is not a reason to leave `seedance-2.0-r2v`, its Seedance 2.0 reference-to-video default. According to the skill, passing one `--reference-image` to R2V is functionally identical, from the user's perspective, to passing `--image` to i2v. R2V also keeps `@Image1` labels, `--reference-audio` and multiple `--reference-image` inputs, so the skill calls i2v for a short clip "a downgrade with no upside." It allows `seedance-2.0-i2v` in two cases only: the user explicitly opts in, or `seedance-2.0-r2v` is not in the model registry. The switch is never to be made silently.